**Worked example: a customer's bucket fails its daily check under EFS**

A platform on Claude Platform offers Enterprise Frontier Safeguards (EFS) to a customer who holds their own storage bucket. One day the bucket fails its daily check.

Anthropic usually sends the email about this to the platform's organization, not to the customer. The same routing applies when an encryption key is revoked or disabled. The customer is the one who can repair the failure in their cloud account, so the platform's team passes the news on to them. Recovery then proceeds as it does for any failed bucket, or for any failed key when a key is the cause.

Afterward the team reviews how it detects such failures, because the email alone shouldn't be counted on. It adds two more signals:

- It asks this customer, and every other customer with their own bucket, to confirm that new objects keep arriving.
- It subscribes to encryption key events and customer-owned storage events, which are available on Claude Platform.

During the conversation, the customer asks the platform to answer a Safety Case for them. The team explains that a customer holding their own bucket reviews their own Safety Cases and that the platform can't respond to those. Its team reviews Safety Cases when the platform holds the bucket. The platform is nonetheless this customer's contact for Safety Cases. The team also avoids pointing the customer to the Enterprise Frontier Safeguards FAQ as an answer, since it doesn't cover companies that get EFS through a platform.